A speedup can leave a Claude API bill unchanged and still alter what the application returns. Price and answer quality are separate questions, and only running the project's quality eval settles the second one. Before that run, calling a latency change harmless, free or incapable of affecting output is unsupported. For this reason `/claude-api latency-optimize`, the claude-api skill's latency workflow, reads the phrase "adds no cost" narrowly, as a claim about money spent and nothing more.